**Leaving a pause unanswered on purpose**

A theatre's lighting assistant renders cue previews that take minutes. Whenever Claude asks to pause, the developer's code fires back "not ready" at once and makes another request that carries no news.

For async tools on the Claude Messages API, on models that support them, the loop should hold the `wait` call. Holding means leaving it unanswered until a running call finishes or the time limit passes. It applies under two conditions: the response consists solely of `wait` calls, and a call is running. With nothing running, the `wait` call is answered right away.

Anthropic's Python tutorial checks the first condition with `all(call.name == "wait" for call in calls)` and holds for at most 600 seconds. When the preview finishes, the answer to the `wait` call and the preview's late result, its final output, go out in the same `user` message.